# Session Review: Three Context Costs in a Claude Code Workflow

A developer's Claude Code session kept running short of context. The context window is limited, and it is charged for every message sent, every file Claude reads, every command or tool call it runs, and every tool result returned. The review found three habits worth changing.

**Finding 1: a vague prompt.** The session opened with:

```
fix the login bug
```

Four words look cheap, but they cost more over the long run. Lacking clear instructions, Claude has to explore more of the codebase and reason out the intent on its own, and that takes far more space than a detailed request. A more specific version:

```
The login form submits with an empty password field. Add a check in the form's submit handler that shows an error message instead.
```

**Finding 2: unrelated MCP servers left on.** MCP servers supply extra tools to Claude Code. Several were connected for other projects. By default each one loads just its tool names and instructions, with a tool's full details fetched only when Claude needs it, yet each server still uses some room. Consider switching off the ones this project does not use.

**Finding 3: lookups in the main conversation.** The developer asked "where are the authentication endpoints located?" directly. Only the answer mattered, so a subagent, which has its own separate context window, was the better fit. It would have done the digging and handed the main agent a summary.